**Q: So after onboarding with the legal-clinic plugin, the AI does the legal analysis and I just file whatever it writes?**

That is not how the work is divided. The opening script of the ramp skill, the student onboarding in Anthropic's legal-clinic plugin (anthropics/claude-for-legal), has Claude tell the student: "everything I generate is a starting point, not a final answer. You do the analysis." The script assigns three roles. The student analyzes, the professor reviews the student's work according to the supervision style configured for that clinic, and the tool handles formatting and the first draft. The stated purpose is that the student's time goes to the lawyering, and the script adds, "not on writing 'Dear Judge' for the twentieth time."